**Create in AWS** hands you a setup file, either a CloudFormation template or a Terraform file, when you set up customer-owned Amazon S3 storage for Enterprise Frontier Safeguards (EFS), a beta feature. Read the file before running it: it contains each role's complete policy, down to every action and condition. One value is yours to set, `ReviewExpiryDays` (`review_expiry_days` in Terraform), which governs when Safety Case files and your team's responses expire.